A conference attendee has finished the exercises in which an agent kept notes across two conversations. Now she wants the exact command that consolidates those conversations, and some older ones, into a fresh set of memories.

Anthropic's "Agents that remember" workshop starts a dream, the batch job that distills Claude Managed Agents transcripts into a new memory store, like this:

```bash
DREAM=$(ant beta:dreams create \
  --model claude-opus-4-7 \
  --input "{\"type\":\"memory_store\",\"memory_store_id\":\"$MEM\"}" \
  --input "{\"type\":\"sessions\",\"session_ids\":[\"$HIST1\",\"$HIST2\",\"$HIST3\",\"$SES_C\",\"$SES_D\"]}" \
  --instructions "I am attending CwC, and I want to remember what I've learned." \
  --format json | jq -r .id)
```

The model is `claude-opus-4-7`. One `--input` names the existing memory store, and the other lists five sessions: the three historical sessions seeded by the bootstrap script (`$HIST1` to `$HIST3`) and the two run with memory attached (`$SES_C`, `$SES_D`). Piping `--format json` output through `jq -r .id` captures the dream ID.